Code that handles a failed attempt to remove a User from an RBAC Group has two kinds of error to expect from the Claude API. One kind is the general HTTP errors that any method may return. The other is the set of codes specific to the Remove RBAC Group Member endpoint (`DELETE /v1/organizations/rbac_groups/{rbac_group_id}/members/{user_id}`, Claude Enterprise organizations only), such as `sandbox_egress_restricted`. To read one of those specific codes, the caller looks in the response body at `error.details.error_code`.